**What continuous integration checks for Claude Commerce Agents**

Because the pin files install the commerce packages from their own directories and never from the public index, CI for Anthropic's commerce-agents repository checks that those names stay unregistered there. It also builds eight web apps and installs on two Python versions from `requirements-dev.txt`, the file that brings in pytest and ruff. Locally, linting, formatting, tests and the repository check run as:

```bash
ruff check . && ruff format --check . && pytest && python scripts/check.py
```

A single live travel conversation, which requires a key, comes from `python scripts/smoke_chat.py --vertical travel`. Everything in the first line plus deploy dry runs and web builds comes from `python scripts/verify_all.py`.